**Finetuning Claude for a safety research project**

A safety researcher whose study requires finetuning a Claude model cannot obtain that access through Anthropic's free research credits. AWS Bedrock is where finetuning of Claude models is offered, in preview mode, while Anthropic itself currently gives no finetuning access via an API. Both points come from the FAQ of the External Researcher Access Program, which places the Bedrock preview outside what the program covers.